**Why Claude Code changed the interval you asked for**

Ask for a repeat every `7m` or `90m` in Claude Code and you get a nearby value, which Claude reports: those intervals don't map to a clean cron step, so the closest one that does is used. A value in seconds goes up to the nearest whole minute, since cron works in one-minute steps. These rules govern `/loop`, whose interval takes `s`, `m`, `h` or `d` (seconds, minutes, hours, days) and may either lead the prompt (`30m`) or trail it (`every 2 hours`).